A pharmacy-supply analyst cuts the lot number out of a photographed carton label and sends Claude the small cutout at its original size. The print is still tiny, and he wonders whether cropping alone can help.

Claude measures images in visual tokens, one per 28x28-pixel patch. The larger a crop is drawn, the more patches each element inside it covers, and that is what makes small details legible. For this reason the Claude Cookbook's Python zoom tool does not stop at cropping: it magnifies every crop to the largest aspect-preserving size within the model's image limits. Those are 2576 pixels per side and 4784 visual tokens on high-resolution-tier models such as claude-fable-5 and claude-sonnet-5, and 1568 for both on the standard tier.

```python
zoomed = cropped.resize(
    zoom_size(cropped.width, cropped.height), PILImage.Resampling.LANCZOS
)
```

`cropped` is the Pillow crop from the full-resolution original, and `zoom_size()` is the recipe's helper that returns that largest size.